**Q: I assumed time limits only help with rare runaway jobs. Is there anything time-related I can put in a prompt to speed up my ordinary Claude API agent tasks too?**

There are two prompt changes to try: tell the model that time matters, and show it the elapsed time. Both aim to shorten the typical task, not only the slowest tail.

Your assumption does hold for enforced stops such as a task timeout in your code. Set above what healthy tasks need, a stop rarely moves the median or 90th-percentile time. Elapsed time is different because it is a signal the model can see and pace itself to. Append it after the newest user message so the cached prefix still matches, and run your eval, since pressure to finish can cost quality.